Amara, a platform administrator, named her company's plugin catalog `_internal`. When she added it to Claude Code, she got this:

```text
Cannot add marketplace "_internal": Claude Code cannot install plugins from a marketplace with this name.
```

A marketplace is a plugin catalog, and the `name` in its `marketplace.json` has to be valid as the part after `@` in a plugin id such as `my-plugin@my-marketplace`. That part must start with a letter or digit, and `_internal` starts with `_`. Claude Code therefore refuses the add, and nothing gets registered.

Amara owns the marketplace, so she changes `name` in `marketplace.json` to something like `internal-tools` and adds the marketplace again. A developer who hits the error on someone else's marketplace has to ask the owner to rename it. Before v2.1.295, Claude Code reported adding `_internal` as successful.